**Live chat streams, nightly job batches. Can both share a tool-search setup?**

*We have one large tool catalog. The support chat streams responses from the Claude API, and an overnight job uses the Message Batches API. I was told server-side tools only work on plain, non-streamed calls.*

For the tool search tool, that's wrong on both counts. Tool search, which lets Claude find and load tool definitions on demand, works with streaming enabled: the search call and its results arrive as events in the stream, with a pause while the search runs. It can also be included in requests submitted through the Message Batches API. Your chat and your overnight job can each send the search tool along with the deferred definitions from the same catalog.